**Q: I'm writing error handling around the call that updates Claude Code managed settings configuration. Where's the machine-readable reason, and what does `request_body_timeout` want from me?**

Look at `error.details.error_code` in the response body. For `POST /v1/organizations/claude_code/managed_settings/configuration`, its values include:

- `cmek_key_disabled` (HTTP 400)
- `request_body_timeout` (HTTP 400)
- `settings_document_limit_exceeded` (HTTP 400)
- `settings_history_limit_exceeded` (HTTP 400)
- `sandbox_egress_restricted` (HTTP 403)

`request_body_timeout` means that the request body didn't finish arriving in time, so nothing was done. Send a smaller body, or send it over a faster connection. Since four of the codes share status 400, branch on the code instead of the status alone. The endpoint can also return the Claude API's general HTTP errors. It belongs to the Claude Code Managed Settings API, which is in beta for Claude Enterprise organizations only.